Three teams at a media group keep their encryption keys in three places: one in AWS KMS, one in Google Cloud KMS and one in Azure Key Vault. The developer writing the group's provisioning script wonders whether each cloud needs its own Claude API call.

One beta endpoint covers all three. Create External Key (`POST /v1/organizations/external_keys`) registers a key for the caller's organization through the `provider_config` body parameter, which holds the KMS provider identity and auth coordinates. It takes one of three forms:

- `BetaAWSExternalKeyConfig` for AWS
- `BetaGCPExternalKeyConfig` for Google Cloud
- `BetaAzureExternalKeyConfigParam` for Azure Key Vault

His script picks the matching form for each team's key. The other body parameters, `display_name`, `geo` and `user_profile_id`, are optional. He should leave out `user_profile_id` only for the organization's own keys, never for a customer's key, because a user profile cannot be added later.